**In the Zoom plugin's React transcription panel, the button to turn captions on vanishes once they're running, right?**

Yes. The `LiveTranscription` component for the Zoom Video SDK for Web renders its "Enable Captions" button only while the `isEnabled` state is false. Clicking it awaits `startLiveTranscription()` on the transcription client. The click handler does not set the state itself; the `caption-enable` event, whose payload is a boolean, updates `isEnabled` through `handleEnable`.

```typescript
const handleEnable = (enabled: boolean) => {
  setIsEnabled(enabled);
};
client.on('caption-enable', handleEnable);

const startTranscription = async () => {
  await transcriptionClient.startLiveTranscription();
};

// in the JSX
{!isEnabled && (
  <button onClick={startTranscription}>
    Enable Captions
  </button>
)}
```